Reusing an MCP server's tool list across turns, without a fresh request to the server, depends on what the client replays. Two things are needed: the assistant message goes back unmodified, including the blocks at its start that came from the fetch, and the `mcp-client-2026-09-15` beta header stays on each request that contains one of them. Application code may skip those blocks when reading but should not strip them from history. On the Claude API and Claude Models on Google Cloud (Anthropic managed), they are the `mcp_tool_listing` blocks.